**Link-supplied folders are untrusted in Claude Desktop**

The `folder` parameter of the deep links `claude://code/new` (Claude Code) and `claude://cowork/new` (Claude Cowork) passes an absolute path to Claude Desktop on macOS, Windows, and Linux. Claude Desktop treats any folder that arrives this way as untrusted. It always shows a confirmation dialog before adopting the folder as the working directory, and having trusted the same folder before makes no exception.

```
claude://code/new?folder=%2FUsers%2Fme%2Frepo
```

Opening this link prompts the user to confirm `/Users/me/repo` every time.